**Progressive disclosure in Agent Skills**

Progressive disclosure means that Claude selectively loads only the Skill files a task requires. The filesystem-based model of Agent Skills is what makes it possible. Consider this Skill:

```
bigquery-skill/
  SKILL.md          (overview, points to reference files)
  reference/
    finance.md      (revenue metrics)
    sales.md        (pipeline data)
    product.md      (usage analytics)
```

Given a question about revenue, Claude reads `SKILL.md`, finds the pointer to `reference/finance.md`, and calls bash to read only that file. `sales.md` and `product.md` remain on the filesystem at zero context tokens until needed.